Nadia teaches a web development bootcamp and wants a few ready-made rules to show students: one for unsafe file permissions, one for leftover debugging and one for untested work.

The help for the hookify plugin (anthropics/claude-plugins-official), which defines rules as markdown files, has an example for each. `block-chmod-777` uses `event: bash` and `pattern: chmod\s+777`, and its message calls chmod 777 a security risk and advises specific permissions instead. `warn-console-log` uses `event: file` and `pattern: console\.log\(`, with a reminder to remove debug logging before committing. `require-tests` uses the `stop` event and asks whether tests were run before finishing:

```markdown
---
name: require-tests
enabled: true
event: stop
pattern: .*
---

Did you run tests before finishing? Make sure `npm test` or equivalent was executed.
```

Each rule goes in its own `.claude/hookify.{rule-name}.local.md` file.